Querying only the Compliance API's local session endpoints can miss some conversations from one Claude product, because those conversations may instead be remote sessions or chats. That product is Claude in Chrome. Its classic side panel and scheduled shortcuts running on the user's machine appear as local sessions with `product_surface` `claude_in_chrome`, but all three forms are possible. Claude Enterprise organizations have this session coverage in beta.